The "Insert" option in the right-click menu of Claude Sheets, Claude's built-in spreadsheet (beta on Pro, Max, Ultra, Team, and Enterprise plans), adds a "Dropdown," "Checkbox," or "Date" to a cell. Double-clicking a date opens a date picker for changing it, unless a formula calculates that date. On Team and Enterprise plans only, typing @ in a cell lets you select a person from your organization. One cell can hold several people; click it to add more.